SMS Follow-Up Automation, the third Zoom Phone scenario in the partner-built Zoom plugin for Claude (Anthropic's `knowledge-work-plugins` repository), combines two mechanisms: the `zoomphonesms://` URI scheme and the SMS events of Zoom Phone Smart Embed. Used together, they trigger follow-up tasks and SLA timers. SLA is short for service-level agreement, and an SLA timer tracks time against such an agreement.